One rate row in a Claude apps gateway can price all spellings of a model on its upstream. Writing a built-in ID like `claude-sonnet-4-6` reaches the dated forms, the regional Amazon Bedrock forms, and the Google Cloud's Agent Platform forms that the meter treats as that model. Writing something else, for instance an inference-profile ARN or an alias, makes the gateway compare it, ignoring case, with the client's requested ID or the upstream string. Either value goes in the `model` field of a `pricing.overrides` row in `gateway.yaml`.